**Q: What's the "degradation map" in Claude for Manufacturing?**

It is a table in the config profile that the Claude for Manufacturing plugin's `onboarding` skill defines. Each row names a config item, the skills that read it, and what the consuming skill does when that item is missing. The missing behavior is always "state the limit," never "guess."

Onboarding's step 11 gaps list, which reports what is still missing, is generated from this table. The table is also the contract that all twelve of the plugin's skills are built against. The profile captures every value listed in it, regardless of which skill happens to read that value in a given run.